When Claude asked Priya, a mobile developer, several either-or questions about a refactor, she typed replies such as "1b, 2a, 3c" and hoped that she had matched them up correctly. Her sidebar was also cluttered with abandoned sessions from planning work.

Claude Desktop v1.15200.0 (2026-06-23) addressed both. In Code, it added an inline card for multiple-choice questions from Claude. Priya picks an option on the card and steps through each question in turn. Her choices are then sent together as a single reply, so she no longer has to compose the answer list by hand.

For the clutter, the same release added the ability to delete Cowork sessions. The deletion is available from three places in Cowork: the sidebar, recents, and Spaces views.